**`MagicMock` in anthropic-sdk-python tests**

`MagicMock` is ruled out for tests in the anthropic-sdk-python repository, home of the Anthropic SDK for Python. The repository's CLAUDE.md contributor guide tells contributors not to use it, and it also tells them not to call private methods from a test. The stated reason covers both practices: "those tests keep passing when the wire behaviour breaks." Wire behaviour here means what the SDK actually sends over HTTP. The guide's alternative is to mock HTTP with `respx` or an `httpx2.MockTransport`.